`skill_name`, `skill_display_name`, `plugin_id` and `share_status` identify the skill in each `data` row returned by the Claude API's Get Skill Usage endpoint (Claude Enterprise plan, `read:analytics` scope). `skill_name` is always a string. The other three can be null: `skill_display_name` gives a readable name when `skill_name` is an opaque id and the name resolves, `plugin_id` names the source plugin but is null for Anthropic's plugins or when unknown, and `share_status` (claude.ai only) is `private`, `organization` or `public`.

```json
"plugin_id": "plugin_id",
"share_status": "organization",
"skill_display_name": "skill_display_name",
"skill_name": "skill_name"
```